While Claude Code sat waiting for his claude.ai usage limit to reset, game developer Olu opened an older conversation with `/resume` to check something. The reset time passed, and the paused task never picked up.

Claude Code's automatic continue (v2.1.234 or later) waits in the open session and resumes the task after the reset, but the wait ends without continuing the task when the conversation changes hands. These actions all count:

- Switching accounts with `/login`
- Clearing or rewinding the conversation
- Opening another session with `/resume`
- Pulling a session with `/teleport`
- Relaunching with `/tui` or `/restart`
- Moving the session to Claude Desktop, a background session, or the cloud

Olu's `/resume` was one of them. Next time he wants the task to carry on unattended, he leaves the conversation where it is and avoids these actions until the limit resets.